The `source` attribute of the `anthropic_beta_rbac_role` data source, in the Anthropic Terraform provider, says whether an RBAC (role-based access control) Role is built-in or custom. It is read-only, and its nested schema has two read-only attributes:

```
source.built_in  (Attributes)
source.custom    (Attributes)
```

These two may not remain the only possibilities. The attribute's description warns: "More values of `type` may be added, so do not treat every role that is not `built_in` as `custom`."